**From raw podcast to finished episode**

Pre-show chatter, retakes, and filler words are the parts of a raw interview or podcast recording that get taken out on the way to a finished episode. The user's own music, intro, or outro is then part of what gets added, and if the show is on video, speaker cuts are applied too. Descript's plugin in the Claude marketplace calls this component `edit-podcast-recording`.